The short report summary in Claude for Manufacturing has six ordered items, each one sentence. First comes safety, one line per item: a safety-flagged record, a record under "Blocked — safety status unknown", or "Safety status: not assessed". Next are the site, production day and freshness state (data complete, or the gap), then the headline of good output against plan with OEE (overall equipment effectiveness) or why it is not computed. Up to three one-line exceptions follow, then decisions waiting today or "No decisions waiting today.", and last the full page's URL or file path. Lockout lines lead, in full, outside the word limit.